Two sisters share dinner planning. On Claude's desktop app, Marta gets a neatly formatted recipe card, while Elena, also on desktop, gets none and assumes she needs a more expensive plan.

The plan is not the issue: visual responses and interactive content in the Claude apps are available to all Claude users. The weather and recipe displays, known as data display widgets, have an extra requirement, though. They work only when web search is enabled, so Elena's first step is to turn web search on.

If the card still fails to appear, her connection is the next thing to check. Data display content needs an active internet connection, and connectivity problems can affect it. The device matters as well: these widgets render on web and desktop, while Claude for iOS and Android delivers the same information as text.